“Admin access needed” is a message in Claude Platform's Verification Portal that calls for two checks when linking a cloud account. First, confirm that you're signed in to the organization you intend to link from, and reopen the portal in the correct one if you aren't. Second, consider your role. With a role that can link accounts, click **Try again**. Without one, ask a person who holds such a role to link the account.